# Troubleshooting: the Claude Code advisor ignores my choice

**Symptom.** You picked a model with `/advisor`, or set the `advisorModel` key, but Claude Code uses a different advisor, uses none, or forgets the pick. The advisor is the server-side tool that Claude calls to get an answer from the model you chose. It is deprecated and turns off starting in January 2027.

**The pick disappeared in the next session.** Normally `/advisor` opens a picker (current choice, eligible models, **No advisor**) and saves the result to `~/.claude/settings.json`. The exceptions are picks made from a Remote Control client and picks made in a session attached to a remote worker. Those apply to the one session and never change `advisorModel`.

**Choosing Fable saved nothing.** Your account requires the usage-credits consent and you haven't accepted it. Claude Code prompts you to run `/model fable`. Do that, accept, and pick Fable in `/advisor` again.

**A different model advises in one session.** Check whether the session was started with `--advisor`. The flag wins over the settings key for that session.

**The advisor stays off whatever the key says.** Look for the environment variable `CLAUDE_CODE_DISABLE_ADVISOR_TOOL`. It turns the advisor off, and no value of `advisorModel` can bring it back.

**The key does nothing on your provider.** On providers where the advisor isn't available, such as Amazon Bedrock, `advisorModel` has no effect. On Claude Platform on AWS, and on Claude Models on Google Cloud (Anthropic managed), the key needs Claude Code v2.1.300 or later, so confirm your version.